Pallet labels at a furniture warehouse are printed from an old desktop program with no API. A contractor wants Claude Opus 4.7 to drive it and needs the right tool version.

Claude Opus 4.7 supports computer use (screenshots plus mouse and keyboard control) only through `computer_20251124`, a beta version that requires the header `anthropic-beta: computer-use-2025-11-24` on every request. The `tools` entry:

```json
{
  "type": "computer_20251124",
  "name": "computer",
  "display_width_px": 1024,
  "display_height_px": 768,
  "display_number": 1
}
```

The same version and header serve Claude Fable 5.1, Claude Mythos 5.1, Claude Fable 5, Claude Mythos 5, Claude Opus 5, Claude Sonnet 5, Claude Opus 4.8, Claude Opus 4.6, Claude Sonnet 4.6, and Claude Opus 4.5, so he could switch among them without changing the entry. Claude Opus 4.5 is the weak choice on that list, because it is deprecated on Anthropic-operated platforms.